**The Expo Plugin for Claude: An Overview**

The Claude plugin marketplace on claude.com carries a plugin called Expo. Its listing describes the contents as "Official Expo skills for building, deploying, upgrading, and debugging React Native apps with Expo."

The subject areas that the listing claims fall into a few groups. On the interface side, it names UI development with Expo Router, SwiftUI and Jetpack Compose components, Tailwind CSS setup, and DOM components. For working with data, it names API routes and data fetching. For shipping, it names CI/CD workflows, App Store and Play Store deployment, and dev client distribution. SDK upgrades complete the list.

Under "What's included," the listing shows six skills whose names begin with `eas-`:

1. `eas-app-stores`
2. `eas-hosting`
3. `eas-observe`
4. `eas-simulator`
5. `eas-update`
6. `eas-update-insights`

All six descriptions open with the same label, "EAS service (paid)." A developer reading the listing therefore learns at the start of each entry that the skill works with a paid EAS service.

Two further entries follow the skills. The first is PostToolUse, which the listing annotates with "Runs after a tool call." The second is UserPromptExpansion, which appears by name only, with no description beside it.